**Letting a Claude Approvals classifier read files beyond the diff**

Some questions about a pull request need more than the diff, such as the surrounding file or the version on the default branch. A custom classifier in Claude Approvals (public beta, Team and Enterprise plans) can get read-only copies of files from the default branch and from the pull request's head. Don't expect everything in those copies: files with names ending in `.pdf`, `.mcp.json`, `.claude/`, `AGENTS.md`, and `CLAUDE.md` are among the omissions. The setting that grants this is the `code` entry under `tools` in the classifier's `def.yml`.